**Comparison: three shorter kinds of prep in the Common Room weekly brief**

The partner-built Common Room plugin, published in Anthropic's knowledge-work-plugins repository, has a weekly-prep-brief skill whose briefing guide tells Claude to match each meeting's research depth to the account type. The depth levels are Full, Standard and Minimal. Standard and Minimal are the lighter two, and a separate edge-case rule creates a third short format, Quick Prep.

| Format | Trigger | Contents |
|---|---|---|
| Standard | Mid-market customer, routine call | Abbreviated account research plus the key attendee |
| Minimal | Small account, quick check-in | 3-4 bullets, single attendee |
| Quick Prep | Same-day meeting | Company snapshot, top signals and 1-2 talking points |

The triggers are of different kinds. Standard and Minimal follow from the type of account and the kind of call. Quick Prep follows from timing: when the meeting is on the same day, Claude skips confirmation and writes the compressed version.

The numbers are easy to confuse. The figure 3-4 counts bullets and belongs to Minimal depth for a small account's check-in. The figure 1-2 counts talking points and belongs to the same-day format.

Quick Prep also carries a visible label, "[Quick Prep]". It is one of two bracketed markers in the guide. The other applies to a meeting whose status is unclear, which Claude includes in the brief with the note "[Status unclear — confirm this meeting is still on.]" A meeting known to be cancelled gets no marker and no prep, because the guide tells Claude to exclude cancelled meetings silently.